# Decision guide: restricting Claude Desktop in Claude for Government

Administrators control what members see in Claude Desktop through Config settings in the Claude for Government Admin Console. Three November 2026 changes affect whether a restriction does what you intend.

**If you want Cowork on but Chat off.** Do not count on the Chat switches. Release 2026.11.05.1 added a notice to the **Claude Desktop home** setting: from November 10, 2026, on Claude Desktop 4.29.0 or later, turning off **Chat in Claude Desktop** or **Advanced file analysis in Chat** has no effect for members who have Cowork.

**If you are considering turning all three products off.** Consider a member with **Chat in Claude Desktop**, **Cowork in Claude Desktop**, and **Code in Claude Desktop** off and no **Claude Desktop home** chosen, where **Separate settings** counts as none. Under a breaking change in release 2026.11.05.1, the outcome depends on the app version:

- On Claude Desktop 1.52386.0 or later, Cowork stayed on until November 9, 2026, 00:00 UTC. From then the member may be asked to restart, after which the app has nothing to open.
- On earlier versions, Cowork stays on, so the three switches do not remove it.

**If members need bypass-permissions mode.** An admin has to allow it. Release 2026.11.10.1 (breaking) extended the **Bypass-permissions mode** setting, under Config > Integrations, to Claude Desktop 1.46388.1 or later in every organization. It had previously applied only where the Config page has a **Claude Code** section. The default is **Blocked**, so the members it newly covered were asked to restart and can't use the mode until an admin sets it to **Allowed**. To keep the mode unavailable on those versions, leave the default in place.